`get_final_message()` is a method on the stream object from `client.messages.stream()` in the Anthropic Python SDK. It consumes the stream for you and returns the complete `Message`, identical to the result of a non-streaming call. This fits large outputs when events need no incremental processing:

```python
client = anthropic.Anthropic()

with client.messages.stream(
    max_tokens=128000,
    messages=[{"role": "user", "content": "Write a detailed market report."}],
    model="claude-sonnet-5",
) as stream:
    message = stream.get_final_message()

print(next(block.text for block in message.content if block.type == "text"))
```

The last line prints the first block of type `"text"`.